Why was an edit made in round two, and which lines did it touch? When hill-climbing a Claude-powered app against a fixed eval, those questions have separate answers on disk. The reasoning, as the analyzer that proposed the edit gave it, is in `v2/change.md`. The diff that was really applied to the codebase is in `v2/change.patch`. The `baseline/` directory has neither file, because it records the app before any round changed it.